Conversion from one step to the next is the later step's total over the earlier step's total, as a percentage rounded to one decimal place: `ROUND(100.0 * SUM(step_2_start) / NULLIF(SUM(step_1_view), 0), 1)`. Wrapping the denominator in `NULLIF` prevents division by zero. The totals are sums of per-user flags such as `MAX(CASE WHEN event = 'page_view' THEN 1 ELSE 0 END)`, computed with `GROUP BY user_id`. Together these pieces form the funnel analysis pattern of `sql-queries`, a skill in the data plugin of Anthropic's knowledge-work-plugins GitHub repository.